**Q: I heard there was a Code with Claude talk about deciding how hard Claude should think on a task. Was that "The Thinking Lever," and what does it get into?**

Yes, that's the one. "The Thinking Lever" is a session from Anthropic's Code with Claude event in San Francisco. It starts from the premise that adaptive thinking and effort controls hand developers a new decision to make: how much should Claude reason for a given task? From there, the session covers thinking budgets and effort levels, along with the tradeoffs that come with the choice in three areas: cost, latency (how long a response takes) and quality. The session's page on claude.com offers a recording to watch.